**Q: How is the spreadsheet laid out in Claude Academy's travel comparison example? I'd like to ask for something similar.**

In that example, Claude puts five destinations (Lisbon, Reykjavik, Dubrovnik, Kyoto and Oaxaca) in side-by-side columns, each with a small thumbnail image at the top. The rows run down through these groups:

- **Travel Logistics:** flight times, costs, June weather and ideal trip duration.
- **Experience Ratings:** overall scores plus culture, food, relaxation, adventure, nightlife, shopping and safety.
- **Best For:** family-friendliness and couples appeal.
- **Budget Analysis:** hotel per night, daily expenses and an automatically calculated 7-day total.
- **Key Highlights:** one-line summaries of what makes each place special.
- **Official Links:** clickable links to tourism websites.

The example prompt asked for all five destinations to be visible at once.